**When my Claude Code workflow fans out to several agents, one starts right away and the rest lag a few seconds. Bug?**

That short wait is default behavior, and it exists for prompt caching. In a workflow fan-out of same-prefix agents, meaning agents whose requests begin with identical content, Claude Code lets the first agent go and holds all the others for up to 5 seconds by default.

The hold gives the first agent time to cache the shared prefix. The remaining agents' first requests can then read that prefix from the cache. Cache reads are billed at the model's cached token rate, which is below the standard input rate.